A `batch` group accepts exactly one limiter type from the Set Workspace Rate Limits endpoint in Claude Platform's Rate Limits API: `requests_per_minute`. List responses can also show `enqueued_batch_requests` on the batch group, but that type can't be set, and including it in the request's `limits` array returns a 400 error. Setting workspace rate limits is not available on Claude Platform on AWS.